**Plugins in `build.gradle.kts` for the Kotlin MCP weather server**

The `build.gradle.kts` file of the Kotlin Model Context Protocol (MCP) weather server tutorial applies four plugins and names `MainKt` as the application's main class:

```kotlin
plugins {
    kotlin("jvm") version "2.3.20"
    kotlin("plugin.serialization") version "2.3.20"
    id("com.gradleup.shadow") version "8.3.9"
    application
}

application {
    mainClass.set("MainKt")
}
```

The two Kotlin plugins share version 2.3.20, while the shadow plugin is at 8.3.9. Running `./gradlew build` verifies that everything is set up correctly.